**Letting a person approve each step of a desktop task in Python**

To have someone approve every action while `claude-opus-5-6` works on a desktop, build the driver with a `confirm` callable that asks about `context.member`, the tool being called. That callable is mandatory while the driver's `type` and `key` tools are enabled. Below, `MyDesktop` subclasses the beta class `BetaAbstractComputerToolset20260801`, while `display` and `ask_user()` are your own code. The driver is opened as a context manager, and the loop is run by `client.beta.messages.tool_runner`:

```python
from anthropic import Anthropic

client = Anthropic()
with MyDesktop(
    display,
    confirm=lambda context: ask_user(f'Allow the "{context.member}" tool?'),
) as desktop:
    runner = client.beta.messages.tool_runner(
        model="claude-opus-5-6",
        max_tokens=1024,
        tools=[desktop],
        messages=[
            {"role": "user", "content": "Open a text editor and type a greeting."}
        ],
    )
    for message in runner:
        print(message)
```